Filing thresholds, procedures and waiting periods for deal approvals differ by jurisdiction and change over time, whether the approval is antitrust (an HSR-style filing), foreign-investment (CFIUS) or from an industry regulator. That is the stated reason Claude may not rely on memory for timing when adding a regulatory item to an M&A closing checklist. Instead it has to look up the rules now in force, covering who files, when, what sets off a second request and how long the wait runs, citing primary sources and confirming they are current. This instruction appears in the closing-checklist skill of Anthropic's corporate-legal plugin in claude-for-legal.